**`advisor_tool_result.content` is a discriminated union**

The `content` field of an `advisor_tool_result` block, returned by the Claude API's beta advisor tool, has one of three types: `advisor_result`, `advisor_redacted_result` or `advisor_tool_result_error`. Which one arrives depends on the advisor model and on whether the consultation succeeded. The enclosing block type never changes, so code should branch on the content's type. In Python:

```python
for block in response.content:
    if block.type == "advisor_tool_result":
        kind = block.content.type
        if kind == "advisor_result":
            print(block.content.text)
        elif kind == "advisor_redacted_result":
            print("encrypted advice")
        elif kind == "advisor_tool_result_error":
            print(block.content.error_code)
```